Before signing off a corrective action that rests on a shift comparison, a quality manager wants to see how overnight production was assigned to days. The `root-cause-capa` skill in Anthropic's Claude for Manufacturing plugin provides for this check. It tells Claude to state the shift boundary rule in the evidence appendix so that the quality manager can compare it with what they know.

The boundary rule decides which production day a cross-midnight shift belongs to. It differs by plant and is captured during the `onboarding` skill. Making it visible matters because an error is silent: night-shift events land on the wrong day, and the pattern check reports a shift difference that is really a bookkeeping difference. The skill's time-alignment reference ranks shift boundaries alongside time alignment as the highest-risk correctness issue in the whole plugin.